**Does the release date of my Claude SDK matter for how the tool runner treats a turn that fails its schema? I'm reviewing our dependencies.**

It does, and the date to look for is August 26, 2026. On models later than Claude 5.5, a response that doesn't match your schema can end with the stop reason `schema_enforcement_failed`. The beta tool runner, which normally executes the tools Claude calls, holds back on such a turn and doesn't run its tool calls.

SDK versions released before August 26, 2026 can run those calls anyway, including a call that Claude never finished. Upgrade to the latest version of your SDK. Upgrading doesn't remove the other exceptions: `generate_tool_call_response()` (TypeScript: `generateToolResponse()`), `run_tools_eagerly` (TypeScript: `runToolsEagerly`), and re-adding the failed turn in TypeScript or PHP can each still cause calls to run.